**If my secrets file has a typo, does the Agent Proxy just skip it?**

*I was going to edit `secrets.yaml`, restart the self-hosted Agent Proxy, and check on it tomorrow. A broken file would only break those credentials, surely?*

The effect is wider than that. If the secrets file doesn't parse, the self-hosted Agent Proxy doesn't start at all, and a long outage can end running runners. Check right after the restart that `/readyz` answers 200. In Kubernetes, wait for the rollout before you make that check.

When the proxy fails to start, look in its log for a line containing `secret config:`. Fix the file and restart the proxy, then confirm `/readyz` again. On a Linux VM, the restart command is `sudo systemctl restart agent-proxy`.